**I trade carry and care about where on the curve the pickup is best. Does the LSEG plugin's carry command look beyond the one tenor I give it?**

It does. The `/analyze-fx-carry` command in the partner-built LSEG Financial Analytics Plugin (anthropics/financial-services) has a step that maps the full carry curve. Claude is told to call `fx_forward_curve` for the pair in two stages, list and then calculate. It then presents the carry profile across tenors from ON through 1Y, with three figures for each: forward points, annualized carry and cumulative carry. The step ends with Claude identifying the sweet-spot tenor on that curve.